**No partial saves when adding Claude Tag plugins**

After a refused plugin update, the Bundle's list is exactly what it was before, even if nine of ten new plugins qualified. The beta Claude Tag API for Claude Enterprise saves all additions or none. To find the cause, look at the IDs that are new to the Bundle, since existing ones aren't checked. If every addition fails, your organization may have restricted changes, which can block adding altogether. A plugin that misses a condition produces `400` with `plugin_not_available`.